**Who picks the moment a conversation gets summarized?**

*Claude API. Me or the server?*

That depends on which of three approaches you take to compaction, meaning the replacement of older turns with a summary.

- **Compaction on demand (beta):** you pick. Compaction happens when you send a request for it.
- **Compaction at a token threshold (beta):** the API picks. You set a trigger, and the API compacts when input tokens reach it.
- **Your own summarizer:** you pick, since it runs in your code.

With the threshold kind you control the trigger level, but the API acts on it during an ordinary request. If your application needs to control when compaction occurs and you still want Claude to write the summary on the server, compaction on demand is the fit.